**Parallel work in Claude Code: an overview**

Claude Code can take on several tasks at once in five ways: subagents, agent view (a research preview), agent teams (experimental and disabled by default), dynamic workflows, and projects (public beta on the Pro, Max, Ultra, Team, and Enterprise plans). Two properties separate them. The first is how involved you stay, which ranges from steering each conversation yourself to letting Claude coordinate a group of workers. The second is location, since the work runs either on your machine or in the cloud.

The location matters most when the work is long. A project is one ongoing conversation in which Claude starts parallel sessions for you, and it suits work that spans many tasks over days or weeks and should keep running while your machine is off. It also suits people who would rather describe the work once than dispatch and track each session.

All five approaches have the same kind of worker: a Claude session. A subagent, a teammate in an agent team, and a session started by a project are all Claude, so none of the approaches brings in another tool as a worker. When a different tool needs to take part, you expose it to Claude as an MCP server. MCP is an open standard, and the server is how Claude reaches the tool.

They also share a cost. Running several sessions or subagents at the same time multiplies token usage, so a job spread across many workers should be planned with that multiplication in mind.